**A decoded key containing the text `axt.anthropic.com/ml-dsa-65`**

Decode the base64 segment of a `verifier_key` from the beta Access Transparency transparency log and you may find `0xff`, followed by the readable text `axt.anthropic.com/ml-dsa-65`, followed by a public key in DER form. To check a checkpoint signature from that key, run ML-DSA-65 verification (FIPS 204) on the note body and supply an empty context string. The Compliance API's `GET /v1/compliance/transparency_log/keys` response labels such a key with the `algorithm` value `ml_dsa_65`.